An access token that Omar sends in a header has been rotated while a reply sat unfinished, and he needs the continuation to use the new one. He is using a message thread, the Anthropic Ruby SDK's beta helper for server-kept conversations, where a resume otherwise reuses the params and `extra_headers` of the call that stopped.

Each param is replaced separately, and `extra_headers` is replaced as a whole. Omar can pass the new value to the call that resumes, or set it with `thread.update`. When a runner does the resuming, `thread.update` comes before `thread.tool_runner`. Giving `runner.params` the value it already has does not count as replacing it.

Two cautions apply. A resume does not reuse `fallback_credit_token` or other `request_options`. The API can also reject a resume that changes request fields, including which user profile, workspace and MCP servers the request uses.